**Claude Code notice: "skill or command name refused"**

"skill or command name refused" is a startup notice in Claude Code. It reports that Claude Code rejected the name of one or more skills or custom commands. Each affected item either didn't load at all, or loaded without its `name` field. The notice gives a count of refused names and states the rule that was broken:

```text
1 skill or command name refused: run with --debug to see which ([names]), rename, then restart — a name may not hold hidden, direction-changing or blank-like characters, < or >, or be over 256 characters
```